If `claude mcp list` prints `Your organization blocks MCP servers that run on this computer unless your admin allows them.`, the restriction comes from the organization's Enterprise Admin Console. Claude Code shows that line from v2.1.335 onward whenever the console's **Allow local MCP servers** switch is in the off position, so the administrator who controls that switch is the person to ask.